**Q: Where does my code find out whether Zoom authentication worked on Windows? And is overriding one method enough?**

The result arrives in a listener. In the Zoom plugin's Windows Meeting SDK example, a class derived from `IAuthServiceEvent` overrides `onAuthenticationReturn(AuthResult ret)` and sets an authenticated flag when `ret == AUTHRET_SUCCESS`. One override is not enough, because the class must also implement the interface's other required methods. You register the listener with `authService->SetEvent(...)`.

```cpp
class MyAuthListener : public IAuthServiceEvent {
public:
    void onAuthenticationReturn(AuthResult ret) override {
        std::cout << "Auth callback received!" << std::endl;
        if (ret == AUTHRET_SUCCESS) {
            g_authenticated = true;
        }
    }
    // ... other required methods ...
};
```

```cpp
authService->SetEvent(new MyAuthListener());
```